**I was about to write cursor-handling code to fetch a Managed Agents session's events page by page. Does the Anthropic Go SDK save me that?**

It does. `client.Beta.Sessions.Events.ListAutoPaging` returns an iterator that requests further pages by itself as you advance, so one loop covers every event in the Claude Managed Agents session. `iter.Next()` moves forward, `iter.Current()` gives the event, and this version prints each event's type and ID:

```go
iter := client.Beta.Sessions.Events.ListAutoPaging(ctx, session.ID, anthropic.BetaSessionEventListParams{})
for iter.Next() {
    event := iter.Current()
    fmt.Printf("%s: %s\n", event.Type, event.ID)
}
if err := iter.Err(); err != nil {
    panic(err)
}
```

Keep the final block. The `ListAutoPaging` call returns only the iterator, and any error is read from `iter.Err()` once the loop has ended.